**Q: I saw MeisterTask in the Claude marketplace and had never heard of it. It's a US-hosted note-taking app, right?**

That is off on both counts, going by how MeisterTask describes itself in its Claude marketplace listing. It calls itself a work management platform, and it says it is "Hosted in Germany and built on simplicity." Notes are part of the product, but they are one piece among several: the listing says MeisterTask brings a team's projects, tasks, and documentation together in one place. The marketplace integration reflects that breadth, since it lets Claude create, search, and update tasks and projects as well as notes.